Students using a history homework helper keep asking, "Where does it say that?" The app sends Claude a set of reading passages and shows the answer, and the developer has written a fuzzy text matcher to guess which passage each sentence came from. It guesses wrong often enough that teachers complain.

The Claude API has a built-in capability for this. Citations, launched on January 23, 2025, let Claude provide source attribution for the information in its answer, so the link between a claim and its origin comes from Claude and not from matching done afterward. On the same date, the Messages API added support for two kinds of documents: plain text documents and custom content documents. The developer can supply the reading passages as documents in the Messages API and use citations in place of the homemade matcher.